Deciding where to put guidance for Claude Cowork depends on whether the guidance is a general rule or a repeatable process. A preference that should hold no matter what the task is, such as tone, belongs with the background rules known as Instructions. The steps for one particular kind of task, which Claude needs only when that task comes up and which teammates might also want, belong in a Skill, since Skills load when relevant and are shareable.